`code_execution_20250522` is the Python-only version of the Claude API code execution tool. It predates the versions that Claude Haiku 5.5 accepts, which start at `code_execution_20250825` and include later ones. Code that uses the Python-only version, for example with Claude Haiku 3.5 or Claude Haiku 3, must move to an accepted version as part of migrating to Claude Haiku 5.5:

```text
Before: code_execution_20250522
After:  code_execution_20250825 (or a later version)
```